Call voicemails belonging to subaccounts have their own entry among Zoom's classic OAuth scopes, one that covers both viewing and managing them. Four of its associated APIs are Get calls (Get user's voicemails, Get account voicemails, Get voicemail details, and Get user voicemail details from a call log), and the other two are Delete a voicemail and Download a phone voicemail. The Zoom plugin's `classic-scopes.md`, in Anthropic's knowledge-work-plugins GitHub repository, gives this scope as `phone_voicemail:master`.